Outcome evaluation in Claude Managed Agents (beta) applies to sessions where you defined an outcome, and it waits for workflow runs. A workflow run executes a program the agent wrote to run many agents. No evaluation starts while a run is open, regardless of whether that run is running or idle. An evaluation can start from the turn in which the agent reads the run's result.